Lena connected Medidata in Claude this morning, signed in to Claude Code with the same account, and restarted it. Now she wants proof that the link carried over before she starts asking about her clinical trial platform.

Claude Code has a command for checking that the Medidata connector is available. She runs:

```
/mcp
```

The connector should appear in the claude.ai section of the list that this command displays. If Lena does not see Medidata there, she selects "Show unused connectors" at the end of the claude.ai section. The check assumes the earlier setup is complete: Medidata connected in Claude under Settings > Connectors, Claude Code signed in with that same Claude account (`/login` switches accounts), and Claude Code restarted afterward.